**Q: With "FDA" in the name, I figured Arca FDA, Trials & PubMed is only about drugs and US rules. So it's no use for my medical device work, which also touches Europe?**

That's mistaken on both counts. The Claude marketplace listing for the plugin, also called Arca Life Sciences, has a medical devices category. It covers 510(k) database search, PMA (premarket approval), predicate devices and substantial equivalence. It also lists GUDID, UDI and AI-enabled devices. For Europe, it names EU MDR and IVDR. Device recalls and MAUDE appear separately under safety. As with the rest of the plugin, the search is read-only over records Arca mirrors, not complete coverage of every database, and filters vary by source.